**Q: Canva didn't standardize on one AI vendor for its employees, correct?**

Correct. Anthropic's customer story reports that Canva deliberately created an ecosystem of AI tools for its employees instead of locking in a single vendor, and Claude was one of the tools in that mix. The reasoning came down to how fast the field was moving. Samantha Garrett, head of Canva's internal AI Solutions team, explained: "We knew there would be rapid developments in different tools that would benefit different groups. We wanted to provide room for experimentation." In other words, Canva expected different tools to suit different teams and left employees room to try them.